`anthropic-version` is an optional string header on the Claude API's Remove a Telemetry Destination Workspace endpoint, the `DELETE` call that takes one workspace off a telemetry destination's workspace list. Anthropic's curl examples for this endpoint give it the value `2026-10-21`, and they use that same value on the Claude API, on Claude Platform on AWS and on Google Cloud (Anthropic managed):

```bash
-H 'anthropic-version: 2026-10-21'
```